**I tweaked our gateway, retested Auto mode, and the safety check card didn't come back. Fixed?**

Not necessarily. In Claude Desktop on an LLM gateway, the card **Auto mode switched to its built-in safety check for this session** tells a user that Claude Code's built-in check has taken over from the provider's review. Once that user selects **Continue**, the card is hidden for 24 hours in their sessions on the same computer, so its absence during that window doesn't show that verdicts are arriving.

For repeat tests, go by the diagnostic report. Open **Help > Troubleshooting > Generate Diagnostic Report**, select **Export to file**, and read the Auto mode lines it contains.